**The `citations` list on a response text block**

`citations` is a field that appears on some `text` blocks in a Claude API response once citations are enabled. The answer arrives as several text blocks. One that states a document-supported claim carries the list; one that only links claims together has no `citations` field at all.

```json
[
  { "type": "text", "text": "According to the document, " },
  {
    "type": "text",
    "text": "the grass is green",
    "citations": [
      {
        "type": "char_location",
        "cited_text": "The grass is green. ",
        "document_index": 0,
        "document_title": "Example Document",
        "start_char_index": 0,
        "end_char_index": 20
      }
    ]
  }
]
```